**How Agent Skills reach Claude during a Messages API request**

Agent Skills are organized folders of instructions, scripts and resources that extend what Claude can do. On the Claude API they run through the code execution tool, and a request lists them in its `container` parameter. For a supported model such as `claude-opus-5-6`, loading has four parts.

*Metadata discovery.* The system prompt gains each listed Skill's name and description. This short summary is what Claude has at the start. The full instructions of a Skill are read only when they are needed.

*File loading.* The platform copies each Skill's files into the code execution container under `/skills/{skill-name}/`. The folder takes the Skill's name and never its `skill_01...` ID. Anthropic's PowerPoint Skill lands in `/skills/pptx/`, and a custom Skill lands in a folder called whatever `name` its `SKILL.md` file declares.

*Automatic use.* Once a Skill is listed, Claude loads and applies it on its own when it is relevant to the request.

*Composition.* Several Skills can work together in one complex workflow, up to a ceiling of 20 Skills for each request.

The two metadata fields come from YAML frontmatter in a custom Skill's `SKILL.md`, and both are constrained. A `name` may use lowercase letters, numbers and hyphens only, can run to 64 characters, cannot contain XML tags, and cannot use the reserved words `anthropic` or `claude`. A `description` cannot be empty, tops out at 1,024 characters, and is likewise free of XML tags. A custom Skill named `brand-format`, for example, satisfies the naming rule, and its files would appear at `/skills/brand-format/`.